**Why one turn's token count looks so small**

Priya runs a chat-style research assistant for a newsroom. A reporter asks five follow-up questions in one conversation, and the token count that Priya logs after the fifth answer is tiny, even though helper agents did a lot of digging.

Her app uses streaming input mode in the Claude Agent SDK, where one `query()` call carries multiple user turns and each turn emits its own result message. She was logging the result's `usage` field, which is narrow in two ways. It covers only that one turn, and within the turn it counts only the main agent loop, leaving out any subagents that the turn ran.

`usage` suits a per-turn view of the main loop. For the whole call with subagents included, Priya reads `modelUsage` in TypeScript or `model_usage` in Python.